**Glossary: names that appear during a database restore of self-hosted Claude Managed Agents**

**`<database>_upgraded`.** The name that your current database receives in the swap. It stays on disk. The restored database takes over the original name, which is why connection settings keep working unchanged.

**`cma-dispatcher`.** The Kubernetes Deployment of the dispatcher, which manages sandboxes. Before the swap, it is stopped and the sandbox pods are ended in every environment. Use each environment's namespace after `-n`:

```bash
kubectl -n cma scale deployment cma-dispatcher --replicas=0
kubectl -n cma wait --for=delete pod -l anthropic.com/role=dispatcher \
  --field-selector=status.phase=Running --timeout=2m
kubectl -n cma delete pod -l anthropic.com/role=sandbox
```

**`pg_stat_activity`.** Where PostgreSQL lists open connections. On Kubernetes, when a rename statement fails because a database is in use, close the connections shown there (a connection pooler's are one example) and rerun every statement that failed.

**`worker_token_key`.** The key of the row in the `store_config` table that holds the key used to sign workers' tokens. A restore brings back the version from backup time. If you have replaced it since then, delete the restored row so that the server generates a new key on startup. On Kubernetes, connect to `<database>` as `<role>`, the database and role named in your connection string, and run:

```sql
DELETE FROM store_config WHERE key = 'worker_token_key';
```

**`cma-server sched`.** The command for listing and ending dynamic workflow runs while no server is running. It matters for backups taken on 0.20.0 or later, because the server resumes each run that was open during the backup and the run can repeat its actions. Its usage is covered in the documentation shipped in the new release's archive.